The triage-nda skill in Anthropic's Legal plugin, found in the GitHub repository anthropics/knowledge-work-plugins, includes a check on marking requirements when it screens an NDA's definition of confidential information. If the non-disclosure agreement requires information to be marked as confidential, the skill asks whether that requirement is workable. As its benchmark, the skill treats written marking within 30 days of oral disclosure as standard.